Five tools make up the tool list of one meeting-recording connector in the Claude marketplace. Three have names that start with `get-meeting-`: `get-meeting-transcript`, `get-meeting-notes` and `get-meeting-metadata`. The other two are `search-meetings` and `get-user-profile`. All five belong to the tl;dv connector for Claude, tl;dv being an AI notetaker and meeting recorder for Google Meet, Zoom and Microsoft Teams.